If newly added investigation data covers an item on the sources checklist, Claude is instructed to prompt the user to update that checklist. This prompt comes after Claude has finished processing the data and has displayed the surface ratio and the list of items surfaced as significant. Both instructions, steps 3 and 4, come from the `investigation-add` skill of the Employment Counsel plugin (employment-legal) in Anthropic's GitHub repository anthropics/claude-for-legal.